"Check a model's effective mode and allowed modes" is a request from AWS's data retention guide that exists only on Amazon Bedrock's `bedrock-mantle` endpoint. During zero data retention (ZDR) setup, it sorts each model you use into one of three cases:

| Result | What to do |
| --- | --- |
| `allowed_modes` includes `none` | The account can use the model with ZDR. |
| `allowed_modes` lacks `none` | Keep the current mode and contact your Anthropic account team. |
| Model not found | Test the model after you set the mode. |

For an account or project that serves Claude Fable, don't change the mode. Contact the account team instead.